**Set limit=100 on memory versions, still got 20 back. Bug?**

Check whether the request also has `view=full`. On List Memory Versions, the Claude API's beta endpoint for a memory store's history (`GET /v1/memory_stores/{memory_store_id}/memory_versions`), the `limit` query parameter is the maximum number of versions per page. It accepts 1 to 100 and defaults to 20.

The `view` parameter decides whether each version includes its `content`. When it is `full`, a page is capped at 20 versions, so a higher `limit` does not enlarge it. To get up to 100 per page, stay on the default `basic` view, which omits content. If you need the content, keep `view=full` and follow `next_page` through pages of 20 or fewer.